Leila tutors adults for a high school equivalency exam once a week. Between sessions her learners tell an AI assistant to "be my tutor", and they report uneven results. She wants to give them something more exact to ask for.

Claude Academy's AI Fluency for Students course recommends defining the role of an AI learning partner, meaning Claude or another assistant set up as a study buddy, with five requests. The learner asks it to:

- always start by understanding what they are trying to learn before helping
- ask questions rather than give direct answers
- check understanding before moving to new concepts
- provide practice problems that build on what they are studying
- point out connections to things they learned before

Leila's learners can work these out together with the AI in the conversation where they set it up.